A merchandising manager is uneasy about letting an agent buy stock for a seasonal sale on the strength of a shaky demand prediction. She asks how such an agent could be told to hand the decision to a person.

StockPilot, the example inventory agent in Anthropic's Code with Claude 2026 workshop, has a rule for this in its reorder-policy skill, called the confidence guard. It applies when a forecast was obtained and its `confidence` value is below 0.6. In that case Claude is told not to place a purchase order automatically. It should write an escalation to `/mnt/user/sinks/outbox.jsonl` using the escalation template of the notify-templates skill, including the `flags` that came with the forecast. Its final answer should then state the recommended quantity, say that human review is required, and give the reason. The reviewer gets a number to judge, and no order goes out automatically.